An agency that builds admin portals has two clients: a bakery franchise on Claude Enterprise and a small weather-app startup that is only a Claude Console customer. Its developer hopes to ship both the same portal, with tabs for events, people, settings, and conversations.

The Compliance API can fill the events tab for both, since Claude Enterprise and Claude Console customers alike get programmatic access to their organization's Activity Feed.

The other tabs work for the bakery alone. For Claude Enterprise organizations, the Compliance API also covers the directory of users, roles, and groups across linked organizations, the effective settings in force for each organization, the chats, files, and projects in claude.ai organizations, and sessions in apps such as Cowork and Claude Code. The startup's build should therefore show the events tab and hide the rest.